A researcher cannot be fully immersed in experimental details or code while also judging that work as though another person had produced it. The Decision Tree Navigation skill in Anthropic's bio-research plugin starts from this constraint. It calls the immersed state Level 1 and the detached, clear-headed evaluation Level 2, and it says the key to navigating a project's decision tree is switching between them often and on purpose. The skill sums up this core principle in the phrase "Learn the altitude dance".